**Surely Anthropic reprices all its Claude benchmark costs to today's rates whenever pricing moves?**

No. The default rule in "Optimizing for cost and intelligence" is that costs are in USD at whichever list prices applied when the benchmark ran. Exceptions are noted. One example is the set of Claude Sonnet 5.5 runs from September 24, 2026, which uses that model's current cache-read price of $0.10 USD per million tokens instead of its $0.20 USD launch price.

A similar default covers who did the measuring: the numbers come from Anthropic-internal runs of the benchmarks, except where an individual reference states otherwise. When you quote a figure, check its reference for the run date and any pricing note.